**Q: I want events streamed to my MCP client as they happen. How does that work, and how do I turn a stream off when I'm finished with it?**

That is push mode in the MCP Events extension (SEP-3415, created 2026-10-05, for protocol revision `2026-07-28` and later). Your client opens a long-lived `events/stream` request, one for each subscription, so watching two event types takes two requests.

Where the events arrive depends on the transport. Over Streamable HTTP, the server delivers them on that request's response stream. Over stdio, it delivers them as notifications on stdout.

To stop, close or cancel the `events/stream` request, which ends the subscription. The server's state is scoped to the lifetime of that request. Push works only for event types that list `"push"` in their `delivery` field.